Once a capped session exists, you may want a different spend limit or no limit at all. Claude Managed Agents, in its `managed-agents-2026-04-01` beta, serves both wishes from one URL. For a different limit, send `{"budget": {"type": "limit", "max_list_cost": {"amount": "4000", "currency": "USD"}}}`, where `"4000"` is cents ($40.00) and must be above the session's consumed list cost. For no limit, send `{"budget": null}`, knowing that a budget can never be put back on that session. Either body goes to `POST https://api.anthropic.com/v1/sessions/$SESSION_ID`.